An astronomy group inherited a large Fortran simulation and has an agent on Claude Opus 4.7 translating it, module by module, into a modern language. One run lasts several hours and is allowed millions of tokens. The developer has been choosing between the `high` and `max` effort settings and would like something in between that suits a job this long.

The `xhigh` effort level fills that gap. Anthropic added it to Claude Opus 4.7 on April 16, 2026, above `high` and below `max`. It was tuned for long-running agentic and coding tasks, those over 30 minutes, with token budgets in the millions, which describes the translation run.

To adopt it, the developer sets the effort level to `xhigh` on the agent's Claude Opus 4.7 requests. No beta header is required.